A developer has inherited a payroll application whose authors left long ago. He needs a list of the rules buried in the code, with some way to check each one.

Anthropic's September 2026 guide to AI-driven code modernization says Claude can do much of this discovery by mapping dependencies and documenting workflows that nobody remembers building. The code modernization plugin has three commands for it, `assess`, `map` and `extract-rules`, which mine business rules with source citations that engineers can then review. The guide also cautions that Claude's discovery alone may not capture how a legacy system fully behaves. Interviews with business users and developers, along with internal documentation, can fill those gaps. Gathering this context may take time upfront, the guide notes, but its quality shapes every decision the modernization workflow makes later.